A record label wants only its royalty-reporting agent to reach the sales tools. The developer considers two shortcuts: matching on `sub`, as she does for employees, or matching on a claim that all of the label's agents carry.

Neither is safe for workload authorization grants, the JWTs that a self-hosted Claude Managed Agents deployment signs to obtain access tokens. `sub` can change, and a claim that agents share can't tell one agent from another.

The identity to use is a pair of claims: `iss` together with `agent_id`. The deployment's operator lists the agents for the authorization server, and the server accepts a grant only when its pair names one of them. The check runs on each request, because the deployment's users can create agents. The operator's test of the `agent_id` check expects `invalid_grant`.